**Q: I added `compaction` to my token-counting call on the Claude API to see how small the summarized conversation would be, but the number didn't change. What did I get wrong?**

Your call is valid, but it can't preview that size. In the beta Messages API, `compaction` on `POST /v1/messages` summarizes the conversation in `messages` and returns only a `compaction` block. The counting endpoint, `POST /v1/messages/count_tokens`, accepts the same parameter and ignores it. The count that it returns is for the conversation in `messages` exactly as you sent it, which is why the figure is the same with or without `compaction`. Read that number as the size of the messages you submitted, not of a future summary.